"Allow external sharing" is a per-artifact menu option that Owners of Claude Team and Enterprise organizations can use while the organization-wide External sharing setting is off. To use it, go to Organization settings > Artifacts, find the artifact under Published artifacts, open its menu, and select "Allow external sharing." Confirm by selecting "Allow external sharing" a second time. Only artifacts already shared with the organization or with invited people appear in the Published artifacts list.